Anthropic's Gradial case study describes the problem that Gradial, a marketing execution platform, set out to address. According to the study, enterprise teams face 20-plus operational steps between a marketing brief and a live campaign. It lists brief building, authoring, design, QA, asset tagging, stakeholder approval chains and coordination across fragmented tools and agencies. The study says this web of steps can stretch campaign execution timelines to weeks.